The cancel-ralph command of the Ralph Loop plugin for Claude Code begins with an existence check. It tells Claude to look for the loop file, `.claude/ralph-loop.local.md`, by running this Bash command:

```bash
test -f .claude/ralph-loop.local.md && echo "EXISTS" || echo "NOT_FOUND"
```

The check prints one of two words. If the result is NOT_FOUND, the command instructs Claude to say "No active Ralph loop found."